Tool support changes in two ways from Claude Haiku 4.5 to Claude Haiku 5.5. The browser use tool is new, and its arrival requires no action in existing code. The computer tool version `computer_20250124` now returns an error, a breaking change, and `computer_toolset_20260801` replaces it. On Amazon Bedrock there is a second valid option: `computer_20251124` also works with Claude Haiku 5.5.